**I was about to ask our primary owner for a fresh credential and redo our throttling before switching off the legacy Claude Enterprise usage and cost reports. Necessary?**

Neither job is needed. When a Claude Enterprise integration moves from the legacy reports (`usage_report`, `cost_report`, `user_usage_report`, `user_cost_report`) to the Usage and Cost Analytics API, the key it already uses carries over. The organization-level rate limit is the same one, and the cursor rules for paging are unchanged too.

Only one header is new, because `/v1/organizations/analytics/usage` and `/v1/organizations/analytics/cost` are in beta:

```
anthropic-beta: analytics-usage-cost-2026-08-24
```

Send it on every request together with your `anthropic-version` header. If you call through the SDK or the `ant` CLI, both headers are sent for you.